Behind a purchasing agent for an office-supply team, the application tracks things that no one types into the chat. A manager turns off auto-approve for orders, a price-list file is replaced on disk, and the token budget for the session runs low. So far the app has reported these as pretend user messages.

Such events are operator-level facts, meaning they come from the application and not the end user. A mid-conversation system message delivers them that way: append a `"role": "system"` entry to `messages` in the Messages API when the change is detected. A change in the available tools can be announced the same way.

```json
{"role": "system", "content": "Auto-approve is now off. Ask before placing any order."}
```

Claude Opus 5.6 gives system instructions precedence over conflicting user requests, and the cached prefix before the new message still matches.